**Q: My Python agent loop on the Claude API handles `end_turn` and `tool_use`. Those are the only two cases that matter, so I can skip the `else`, right?**

Keep the `else`. A response can stop for other reasons, such as `max_tokens` or `refusal`, and your loop must break on them. Suppose a reply is cut off at `max_tokens`. Neither of your two branches runs, so nothing is added to `messages`, the conversation list you send on each call. The loop then sends the same request again, and you pay for it every time.

Add this as the last branch after your `end_turn` and `tool_use` checks:

```python
    else:
        print(f"Stopped early: {response.stop_reason}")
        break
```